# Worked Example: What ABI Filtering Saves in a Zoom SDK Android Build

Consider an Android team adding the Zoom Meeting SDK and estimating how large its APK (the Android app package) will become. The SDK Size Optimization guide in the Zoom plugin for Claude, in Anthropic's knowledge-work-plugins repository, cites these figures from the Zoom Developer Forum:

| Configuration | APK size |
|---|---|
| No Zoom SDK | ~11 MB |
| arm64-v8a + armeabi-v7a | ~97 MB |
| arm64-v8a only | ~71 MB |
| armeabi-v7a only | ~47 MB |

The names `arm64-v8a` and `armeabi-v7a` are CPU architectures. Restricting a build to the ones it needs is called ABI filtering, the method Zoom recommends first for cutting APK size.

The team starts with the broad setting, `abiFilters 'arm64-v8a', 'armeabi-v7a'`, which corresponds to the ~97 MB row. It then narrows the app module's `build.gradle` to modern devices only:

```gradle
android {
    defaultConfig {
        ndk {
            abiFilters 'arm64-v8a'
        }
    }
}
```

That corresponds to the ~71 MB row. Subtracting 71 from 97 gives 26, which matches the expected saving of about 26 MB that the guide states for `abiFilters 'arm64-v8a'`.

The guide's separate size reference for the Meeting SDK agrees on the single-architecture builds, at about 71 MB for `arm64-v8a` and about 47 MB for `armeabi-v7a`, but gives a range of about 97-108 MB when both are included. If the same team ships on iOS, the reference puts a universal Meeting SDK build, covering all architectures, at about 107 MB.